Two builder calls are enough to give a beta messages request server-side refusal fallbacks in the Claude Java SDK: one sets the fallbacks and the other adds the beta flag. They apply to the beta `MessageCreateParams.builder()`, the one used with `client.beta().messages()`. The flag constant is `AnthropicBeta.SERVER_SIDE_FALLBACK_2026_07_01`, paired with `.fallbacksDefault()`. A developer who wants a specific fallback, such as Claude Opus 4.8, uses `.fallbacksOfFallbackParams(...)` instead.

```java
// default fallbacks
.fallbacksDefault()
.addBeta(AnthropicBeta.SERVER_SIDE_FALLBACK_2026_07_01)

// explicitly named fallback model
.fallbacksOfFallbackParams(List.of(
    BetaFallbackParam.builder().model(Model.CLAUDE_OPUS_4_8).build()))
```